**Getting a connector without naming it**

A person who asks Claude for a weekend hiking trail may be shown the connector (MCP server) of a trail-finding app, even without mentioning that app or having connected it before. Shopping is the exception, because a shopping connector has to be named. A limit also applies in chat on Team and Enterprise plans, where the pool consists of connectors the organization has added. This behavior, triggered when a request calls for an app or service, is Claude's connector suggestions.